**Using an oversized request to test a Claude Desktop gateway**

A deliberately oversized request gives an administrator a provider rejection to inspect. Routed through the LLM gateway that serves third-party (3P) Claude Desktop, it shows what the client ends up seeing. The expected result has two parts: the status code is the provider's, and so is the error body. A substituted code or a rewritten body means the gateway does not meet the error forwarding requirement.